Tomás knows the Criminal Law doctrine well enough. What worries him is the shape of the final: whether to rehearse one long fact pattern, short answers or a policy essay.

For that, the exam-forecast skill in the law-student plugin of Anthropic's claude-for-legal repository includes a question-style forecast drawn from the professor's past exams:

```markdown
- **Format likely:** [X issue-spotters + Y short answers + Z policy, or similar]
- **Fact-pattern density:** [fact-heavy / sparse / mixed]
- **Call style:** [one broad call / multiple specific calls / bullet sub-parts]
```

The first line estimates the mix of issue-spotters, short answers and policy questions. The second says whether the hypotheticals tend to be fact-heavy, sparse or mixed. The third describes the call, meaning the question posed about the facts: one broad call, multiple specific calls or bullet sub-parts. Tomás can shape his practice around these three lines, bearing in mind that they are a forecast rather than a prediction.